**Q: I'm new to setting up Claude Code for a team. When people type `/model`, they see a standard list. Can I show the models we actually run, with our own names for them?**

Yes, with the `modelPicker` setting, which requires Claude Code v2.1.242 or later. It lists the models that the `/model` picker offers, in the order you write them and under labels you choose. Your rows can appear after Claude Code's built-in lineup or take its place.

The setting is unset by default, which is why your team currently sees the built-in lineup. Put it in managed settings, user settings or `--settings`, since Claude Code ignores `modelPicker` in project and local settings.